A marina's berth-booking bot on Claude Haiku 5.5 already hides and reveals tools between turns using beta header `mid-conversation-tool-changes-2026-07-01`. Now the `quote_berth` description needs winter wording in chats that are still open. The developer's plan is to remove the tool, then add it back with fresh text.

The plan can't work under that header. It enables `tool_addition` and `tool_removal` blocks by reference only: the block names a tool, as in `{"type": "tool_reference", "name": "quote_berth"}`, and an added tool must already be declared in `tools[]`. Adding it back surfaces the same declaration. Without `inline-tools-2026-09-15`, no block changes a tool under its existing name.

On the Claude API, Claude Platform on AWS, Claude Models on Google Cloud (Anthropic managed) or Microsoft Foundry, send `inline-tools-2026-09-15` and a `tool_addition` with `{"type": "tool_definition", "definition": {...}}`. Otherwise the winter wording waits for new conversations.